`finalMessage()` is the call that delivers the complete message after you start a stream with `client.messages.stream()` in the Anthropic TypeScript SDK. The pair suits a long-running Messages request when the finished result is all you need, and streaming is the recommended way to handle `max_tokens` above 21,333. Code that has to read the stream's events itself should pass `stream: true` instead.

```typescript
const stream = client.messages.stream({
  max_tokens: 30000,
  messages: [{ role: "user", content: "Hello, Claude" }],
  model: "claude-opus-5-6"
});
const message = await stream.finalMessage();
```